**Spotting a Claude API configuration that costs more for no gain**

A Claude API setup is a poor buy when a cheaper one passes the same eval at least as often. Seeing this takes two numbers per configuration: its cost per 10k tasks and its pass count averaged over trials. Plotting those pairs and tracing the highest pass rate reachable at each cost or below produces a staircase, and points in the shaded area beneath it are dominated, or "costlier, no better." The Claude Cookbook's "Cost Optimization on the Claude API" notebook, published August 9, 2026, calls that staircase the Pareto frontier.